**Logging why a batch request failed in C#**

*Some requests in my Claude batch errored. How do I print the error type?*

Pick the errored case, then follow the nested error. In the Anthropic C# SDK, a Message Batches API result item has a `Result`, and `item.Result.TryPickErrored(out var failed)` hands you the failure when that request errored. The error type is at `failed.Error.Error.Type.Raw()`.

```csharp
await foreach (var item in client.Messages.Batches.ResultsStreaming(batch.ID))
{
    if (item.Result.TryPickErrored(out var failed))
    {
        Console.WriteLine($"{item.CustomID}: {failed.Error.Error.Type.Raw()}");
    }
}
```

The doubled `Error.Error` is correct and not a typo. Printing `item.CustomID`, the label you assigned when creating the batch, next to the type tells you which request failed. Here `client` is an `AnthropicClient`.